Tomás renamed a public method on a hand-written helper in anthropics/anthropic-sdk-csharp, the official C# SDK for the Claude API, and the automated compatibility check passed. He assumes nothing broke.

The pass doesn't cover his change. As the repository's CLAUDE.md describes it, CI's `./scripts/detect-breaking-changes` compiles `main`'s generated `Services` and `Models` tests against the PR branch. It only sees the generated API surface. A break in hand-written public API, meaning helpers, adapters, credentials or platform clients, has to be called out by the author, so Tomás must report the rename himself.

A failure needs interpreting too. If the job fails the same way on the base branch without the PR's changes, it is pre-existing drift awaiting release rather than something the PR did.